Raw HTTP failure text reaches Claude whenever a public library's catalog server is down. The C# developer of the library's kiosk would like to supply clearer wording and looks for a place to examine results before they are sent.

The C# SDK's tool runner (beta) has no hook for inspecting a tool result at that point. Error content is controlled from inside the tool body: throw `BetaToolError`, and the runner converts it to a `tool_result` with `is_error: true` and the content you supply.

This is the `Run` property of the kiosk's `BetaRunnableTool`, where `QueryCatalog` is the app's own method:

```csharp
Run = async (toolUse, cancellationToken) =>
{
    try
    {
        return await QueryCatalog(
            toolUse.Input["isbn"].GetString()!,
            cancellationToken
        );
    }
    catch (HttpRequestException ex)
    {
        throw new BetaToolError($"Catalog unavailable: {ex.Message}");
    }
},
```

The `catch` block is also where to log the failure, since the C# SDK doesn't log failed tools.